Teams that run production workloads and want more predictable availability when demand is high are the audience for an Anthropic sales conversation. The company says its AI experts will work with such customers to reach that steadier availability, to remove concerns about capacity, and to optimize what they spend. The offering behind the conversation is Priority Tier, and Anthropic's stated description of it is that it "delivers prioritized computational resources for your production workloads."